Tool calls being denied in a Claude Agent SDK app can simply mean nothing approved them. In the standard mode, Claude Code rejects any call that needs approval unless an allow rule, a hook, a `canUseTool` callback, or a permission prompt tool approves it. There are no mode-based auto-approvals to fall back on; a call needing approval that no allow rule matches goes to `canUseTool`, the app's approval callback. This is how the `default` permission mode works.